Doubling a Claude model's base input price gives what it charges to write a prompt prefix into the 1-hour prompt cache, and adding a quarter gives the charge for the 5-minute prompt cache. For a 500,000-token prefix on Claude Opus 5.6, that means $2 as plain input, $2.50 written to the shorter cache and $4 written to the longer one, from rates of $4, $5 and $8 per million tokens. These two charges are listed as "5m cache writes" and "1h cache writes."